**I've got a first meeting with a prospect on my calendar. Am I right that the meeting-prep-agent part of the Meeting Prep Agent plugin handles prospects too, and isn't limited to people who are already clients?**

Yes, prospects are covered. The meeting-prep-agent component, one of five in the Meeting Prep Agent plugin on the Claude marketplace, builds a briefing pack before either a client meeting or a prospect meeting. According to the listing, the pack brings together four things: relationship history from the CRM, holdings and recent activity, market context, and a suggested agenda. The listing says to use it ahead of any client meeting.